**Q: My MCP tool is registered as `roll_dice`. Is that the name I pass to `--allowedTools` in Claude Code?**

Use the full name that Claude Code gives it. Claude Code names MCP tools `mcp__<server>__<tool>`, with two underscores between the parts. The server part is the name you registered the server under. After this command:

```bash
claude mcp add --transport http quickstart http://localhost:3000/mcp
```

the server is `quickstart`, so `roll_dice` becomes `mcp__quickstart__roll_dice`. That is the value for `--allowedTools`, the flag that lets Claude call a tool without asking first:

```bash
claude -p "Roll three 20-sided dice using the quickstart server and tell me each roll and the total." \
  --allowedTools "mcp__quickstart__roll_dice"
```

The same name appears in `tool_use` blocks in streaming JSON output.